**Auto mode on an unread conversation from an SSH host**

Auto mode offers no protection against the contents of a saved Claude Code session file, yet it can be the mode for the first message on a conversation that the user never read. If a new session would have opened in Auto mode, the resumed one does too; if it would have opened in Bypass permissions, Accept edits is used instead, and users may switch modes later. Claude Desktop 6.28899.6 or later applies this rule to `/resume` on Linux or macOS SSH hosts with Amazon Bedrock.